If claude.ai won't accept a customer-managed encryption key (CMEK) that you are adding, the check on that key has failed. Diagnose it by provider, using the causes of failed verification. On AWS KMS, one such cause is access granted through IAM instead of the key policy. On Google Cloud KMS, the key version may be disabled or destroyed. On Azure Key Vault, a new role assignment may not yet be in effect. The message for this situation tells you that the encryption key "couldn't be added."